After an accidental cleanup wiped a data folder, a research analyst named Joao wants Claude Code never to run deletion commands that begin with `rm`, while everything else is handled as usual.

A `PreToolUse` hook on the Bash tool fits: it runs before each call and receives the call's details as JSON on stdin.

```bash
#!/bin/bash
input=$(cat)

command=$(jq -er '.tool_input.command // ""' <<<"$input") || { echo "Blocked: can't read hook input" >&2; exit 2; }

if [[ "$command" == rm* ]]; then
  echo "Blocked: rm commands are not allowed" >&2
  exit 2
fi

exit 0
```

Exit 2 blocks the call, both for commands starting with `rm` and for input that `jq` can't read. A missing command turns into an empty string, so no decision is made. The final `exit 0` is also no decision: the normal permission flow applies.